**Freeing a place before connecting an authorization server in Claude Tag**

An unused row in the **Gateways** table can block a new authorization server connection in Claude Tag. One way such a row arises is removing a server, whose audience address stays registered as a gateway afterward. Once every place is filled, connecting on the **Federated agent access** page fails until an admin clicks **Remove** on a row that's no longer needed. The error that calls for this cleanup reads "This organization has reached its limit of 5 registered gateways, which includes token endpoints".